A managing director flips to a comparison slide, sees rows of filled and empty circles, and asks what three dots for "scale" means in dollars.

Step 7, comparative analysis, of the competitive-analysis skill in Anthropic's anthropics/financial-services repository avoids that question by pairing each three-dot rating, such as ●●○, with the actual figure in the same cell. Companies sit side by side on dimensions like scale, growth and margins. The skill's template uses placeholder companies:

```
| Dimension | Company A | Company B | Company C |
|---|---|---|---|
| Scale | ●●● $160B | ●●○ $45B | ●○○ $8B |
| Growth | ●●○ +26% | ●●● +35% | ●●○ +22% |
| Margins | ●●○ 7.5% | ●○○ 3.2% | ●●● 15% |
```

The skill's design standards make the same point: a rating should read "●●● $160B", never the dots alone.